Drafting his first weekly team note, a game studio producer cannot tell what belongs under finished work and what belongs under upcoming work. His list of upcoming work already has dozens of minor chores on it.

The 3P format ("Progress, Plans, Problems") in the internal-comms skill of Anthropic's anthropics/skills repository draws the line for Claude this way. The Progress section covers what the team accomplished, focusing mainly on things shipped, milestones achieved and tasks created. The Plans section covers what the team plans to do over the next time period, focusing on what is top-of-mind and really high priority for the team. So a level the studio finished or a milestone it reached goes under Progress. Under Plans, the producer keeps the few items that matter most for the coming period and leaves out the minor chores.